A checkout button on Mei's online pottery shop misbehaves. Each time Claude Code proposes a change, she switches to her browser, clicks through the cart herself and types up what happened. She wishes Claude could drive the browser and check the page directly.

That calls for `playwright-mcp`, an MCP server that gives Claude browser automation capabilities for testing and troubleshooting. MCP servers are programs that add functionality to Claude Code through the Model Context Protocol, and Claude Code has the client side built in. Mei registers the server using the general command, supplying a server name and the command that starts it:

```bash
claude mcp add [server-name] [command-to-start-server]
```

Claude Code connects to the registered server automatically when it starts, so browser automation is available for troubleshooting the checkout and testing her fix.